A game studio wants an agent to run build checks on its own machines, with a fresh sandbox for every job. The developer is about to hand-write a loop that watches for jobs.

For self-hosted sandboxes in Claude Managed Agents (beta), the Python, TypeScript and Go SDKs supply three helpers:

* `EnvironmentWorker` covers polling, setup and tool runs end to end. It suits most cases.
* `work.poller()` (TypeScript: `new WorkPoller()`; Go: `environments.NewWorkPoller()`) polls the work queue and hands over each claimed session, leaving its handling to you.
* `client.beta.sessions.events.tool_runner()` (TypeScript: `client.beta.sessions.events.toolRunner()`; Go: `client.Beta.Sessions.Events.NewToolRunner()`) takes a session ID and a tool list and runs that one session's tool calls. It fits work you have already claimed.

The studio picks the poller, because it wants to launch a sandbox per session instead of running tools in process.